**Is my voice used to train Anthropic's models?**

*A teammate told me that whenever we dictate prompts in the Claude mobile app on our Claude for Work accounts, our voices become training material. Is that true?*

Your teammate is mistaken. For its commercial products, a group that includes Claude for Work and the Anthropic API, Anthropic does not use your voice from dictation on the Claude mobile apps for training its models. Dictation converts your spoken prompt to text; Anthropic then deletes the audio recording and retains the chat's text in accordance with its retention periods. This answer applies to commercial products. For Claude Free, Pro or Max, or Claude Code used with those accounts, read the Privacy Center's separate information on consumer products.